**Q: Can my app file a "more usage" request on behalf of a Claude Enterprise member? And why is `spend_summary` sometimes empty on the pending ones?**

Requests can't be created through the Claude Enterprise Admin API. A spend limit increase request comes into being when a member clicks "request more usage" in claude.ai, and the API then lets you list, approve or deny it.

A request with status `pending` is awaiting admin action. It normally carries a live `spend_summary`, which shows the member's current effective limit (the cap that applies to them) and period-to-date spend while you decide. That field may be null if the summary couldn't be computed, so your client must handle a pending request without one. The API is in public beta for Enterprise organizations with usage credits enabled.